**Why is the tool name written twice in this C# snippet?**

*A colleague's code for the Claude C# SDK sets `Name = "get_weather"` in two spots. Is one of them a leftover?*

No, they belong to two different objects. The tool runner, a beta helper that executes tools when Claude calls them, takes each tool as a `BetaRunnableTool` with three properties: `Name`, `Definition` and `Run`. `Definition` is a `BetaTool`, which carries its own `Name` along with `Description` and `InputSchema`. `Run` is the delegate executed when Claude calls the tool. Anthropic's example gives both names the same value.

```csharp
var getWeatherTool = new BetaRunnableTool
{
    Name = "get_weather",
    Definition = new BetaTool
    {
        Name = "get_weather",
        Description = "Get the current weather in a given location.",
        InputSchema = new InputSchema
        {
            Properties = new Dictionary<string, JsonElement>
            {
                ["location"] = JsonSerializer.SerializeToElement(new { type = "string" }),
            },
            Required = ["location"],
        },
    },
    Run = (toolUse, _) => Task.FromResult<BetaToolResultBlockParamContent>(
        $"Weather in {toolUse.Input["location"].GetString()}: 20°C, sunny"),
};
```